**If I mute PR Steward, does it stop working or go totally silent?**

*Honestly, I like the fixes, but the running commentary clutters my GitHub pull requests. I'm just nervous I'll miss something important.*

Neither happens. Muting PR Steward, the agent that addresses review feedback and failing checks on pull requests you open, reduces its comments while the work continues. It skips most comments that only report progress. Two examples are the first comment it posts and its comment after the pull request merges.

You still hear from it where it counts. While muted, PR Steward keeps replying in review threads, keeps answering questions, and posts a comment when something needs your attention.